**`CRON_TZ=` and the time zone of cron expressions**

`CRON_TZ=` is a prefix that may open the cron field of a Claude Code cloud scheduled task (research preview), and it names the zone in which the hours are written. If the field starts with it, you have two choices: keep the prefix and write hours in its zone, or delete it and write them in UTC. An expression made of five fields alone is in UTC, so this one runs at 9:00 AM UTC on weekdays:

```text
0 9 * * 1-5
```